**Setting a Claude Tag Bundle's instructions from the Anthropic C# SDK**

Setting the instructions of a Claude Tag Bundle from C# was added on 2026-11-16, in Anthropic C# SDK 13.9.0, through an operation called Update Bundle; Bundle started returning its instructions in that release too. It built on earlier work. Claude Enterprise organizations got Claude Tag endpoints on 2026-10-23 in 13.3.0. On 2026-11-10, release 13.8.0 put Claude Tag metrics into the analytics summaries and users reports and gave Claude Tag Slack channel settings a field named `reply_mode`.